Asana cultivates customer relationships as strategic partnerships, shaping products collaboratively, according to Anthropic's customer story. The story said this approach extended to Asana's AI implementation, where at the time of writing the company was running beta programs. Those beta programs explored custom workflows, proactive insights and process improvements. Asana AI, the company's AI offering, is powered by Claude.